**I created a RuntimeClass called `runc` with kubectl. How does the self-hosted Claude Managed Agents sandbox chart find out about it?**

You name the class in the sandbox values file. Add these lines to `cma-values.yaml`:

```yaml
runtimeClass:
  name: runc
  create: false
```

The `name` value points the Helm chart at the class for `runc`, the standard container runtime. On Amazon EKS, `create: false` has a specific job: it stops the chart from creating a RuntimeClass of its own. The next step after editing the file is to install or upgrade the sandbox chart with Helm, passing the file with `-f cma-values.yaml`.